An angel investor studying Kepler wonders why a startup with a general-purpose system would pick such an unforgiving first market. Anthropic's April 30, 2026 article on how Kepler builds with Claude says the choice was deliberate. Kepler's platform is domain-agnostic by design, meaning it is not tied to one industry. The team began in finance because it is one of the most demanding environments for AI, and the article names four reasons: dense data, overloaded terminology (terms that carry more than one meaning), complex calculations, and zero tolerance for error. The logic is that an architecture built to survive that scrutiny can be applied elsewhere. The first result was Kepler Finance, a research platform where analysts ask questions in plain English and receive verifiable answers.